**Q: Can a one-turn system reminder double as my cache breakpoint? It's the final message, so it looks like the natural spot.**

It can't. In the Claude API, a system message with `clear_at: "next_user_message"` (beta `mid-conversation-system-clear-at-2026-08-21`, available wherever mid-conversation system messages are) is not cache-eligible, and putting `cache_control` on it gets a 400 error. A breakpoint is the `cache_control` marker that ends a cached prefix, and here it goes on the user turn just before the reminder:

```json
"messages": [
  ...history,
  {"role": "user", "content": [
    {"type": "text", "text": "...", "cache_control": {"type": "ephemeral"}}
  ]},
  {"role": "system", "content": "Answer in one paragraph.", "clear_at": "next_user_message"}
]
```